**Q: I set a Microsoft 365 write tool to Always ask in Claude, so scheduled tasks can't touch it since nobody's around to approve, right?**

**Always ask** isn't the setting for that. With this limit on a Microsoft 365 connector tool, a scheduled task in the cloud may wait for approval, or it may finish without using the tool. If your goal is to keep scheduled tasks from using the tool, set it to **Blocked**. Keep in mind that **Blocked** applies broadly: Claude can't use that tool through this connector for any member, in conversations as well. Both limits are available on Team and Enterprise plans under **Organization settings > Connectors**, in the **Microsoft 365** connector's details.